**Passing the web search tool in the `tools` array**

The `tools` array of a Claude API call is where the web search tool's schema goes. In Python:

```python
web_search_schema = {
    "type": "web_search_20250305",
    "name": "web_search",
    "max_uses": 5
}
tools = [web_search_schema]
```

Once the schema is included in the call, Claude decides automatically when a web search would help answer the user's question. The Web Search tool has to be enabled for the organization in the settings console before this works.